**The Anthropic SDK is built on httpx, so httpx tooling just works?**

*That was my understanding from a while back. We rely on `respx` in tests and Sentry in production, and I expected both to pick up Claude calls automatically.*

That doesn't hold by default. The Anthropic Python SDK sends its requests through `httpx2`, an API-compatible fork of `httpx`. Tools that patch the `httpx` package itself therefore miss SDK traffic. That group includes `respx`, Sentry's `httpx` integration, `pytest-httpx` and OpenTelemetry's `HTTPXClientInstrumentor`.

The fix is one call at startup, before anything imports `httpx`:

```python
import httpx2

httpx2.alias_httpx()
```

From then on `import httpx` resolves to `httpx2` for the entire process. Under `pytest`, `conftest.py` runs too late for `respx` and `pytest-httpx`, so place the call in your own module and load it with `python -m pytest -p <module>`.